Two months before a Model Context Protocol (MCP) specification release, a client developer named Fatima spots a confusing sentence in the upcoming text, and she also thinks of a new capability she would like added. MCP's SEP-3398 (accepted 2026-10-14) handles these requests differently. The release is past soft freeze, the milestone 2.5 months out when release managers publish the frozen scope and the list of deferred proposals.

Between soft freeze and hard freeze, which begins 1 month before release, changes are restricted to bug fixes, polish, and clarifications inside that scope. Fatima's wording fix qualifies if it falls within the published scope. It goes through normal review and applicable testing requirements, and it must be merged before hard freeze. Her new capability moves to a later cycle, as any new feature or substantial redesign does.